Three files are cited as the inputs behind the sample hiring analysis for the fictional TechStart Inc: `hiring_costs.csv`, `burn_rate.csv` and `revenue_forecast.json`. They are listed at the very end of the report, after the key takeaways for leadership, on a line labelled "Data Sources". That report is `hiring_decision.md`, the sample output of the Claude Agent SDK chief of staff agent example in Anthropic's claude-cookbooks repository on GitHub.